**Sections 6, 7 and 8 of the clinical-trial-protocol skill's template compared**

Three consecutive parts of `FDA-Clinical-Protocol-Template.md`, the protocol template in the clinical-trial-protocol skill of Anthropic's anthropics/healthcare repository, deal with giving the study intervention, stopping it, and assessing participants. The study intervention is the drug, biologic or device being tested.

| | Section 6 | Section 7 | Section 8 |
|---|---|---|---|
| Heading | Study Intervention | Study Intervention Discontinuation and Participant Discontinuation/Withdrawal | Study Assessments and Procedures |
| Second-level subsections | Five | Three | Four |

Section 6 opens with administration (6.1), which takes a description of the intervention and its dosing and administration. Subsection 6.2, Preparation/Handling/Storage/Accountability, has four parts: acquisition and accountability; formulation, appearance, packaging and labeling; product storage and stability; and preparation. The remaining subsections are measures to minimize bias through randomization and blinding (6.3), study intervention compliance (6.4), and concomitant therapy (6.5), which includes rescue medicine.

Section 7 is the shortest of the three, and its subsections have no further subdivisions in the table of contents. It gives separate headings to discontinuation of the study intervention (7.1), a participant's discontinuation or withdrawal from the study (7.2), and participants lost to follow-up (7.3).

Section 8 starts with Efficacy Assessments (8.1) and Safety and Other Assessments (8.2). It continues with Adverse Events and Serious Adverse Events (8.3) and Unanticipated Problems, abbreviated UP (8.4). The last of these covers how such problems are defined, how they are reported, and how they are reported to participants.